A backend developer who writes mostly Python wants hard numbers on whether Claude Fable 5 beats Opus 4.8 on that language. JetBrains, which tests models on its private repositories, reported results through its CTO Vladislav Tankov in an Anthropic interview dated August 13, 2026. In JetBrains's evaluation suite, Claude Fable 5 had the best Python pass rate, 44.3%, while Opus 4.8 reached 28.2%, a 16-point jump. Compared task by task, Claude Fable 5 solved 18 Python tasks that Opus 4.8 missed and lost only 2. These figures come from JetBrains's own suite, so they describe JetBrains's tasks and are Tankov's report of them.